A task budget is a token allowance that the Claude API shows to the model so that the model can pace itself, and that visibility is why it saves money where other budget controls only cap damage. It is advisory: it steers the model and does not halt it. Adherence therefore has to be verified on the actual workload. Task budgets are in beta, carry a streaming requirement, and are unavailable on some current models, so check support before wiring one in.